Developers starting a new integration that reads Claude Enterprise token usage should build on the Usage and Cost Analytics API and its endpoint `GET /v1/organizations/analytics/usage`. Teams with an integration already in place can move it by following the guide titled "Migrate from the Claude Enterprise usage and cost reports". The endpoint they would be leaving has a similar path, `GET /v1/organizations/analytics/usage_report`, and it is one of the legacy Claude Enterprise usage and cost reports.